**Step one of EFS bucket replacement: open Safety Cases**

Bucket replacement in Enterprise Frontier Safeguards (EFS, beta) on Claude Models on Google Cloud (Google managed) opens with the current bucket's Safety Cases, which automated review raises when it finds possible misuse. The platform responds to each open one and then waits for them to close before going further. Finishing the replacement doesn't release the old bucket, which has to keep working until it expires.